An operations engineer is moving a Zoom integration from a laptop to a staging server and needs to find where the app learns the address of its cache. The app is built on the Zoom plugin's Server-to-Server OAuth with Redis example, from Anthropic's knowledge-work-plugins repository. The answer is in `configs/redis.js`:

```javascript
const redis = require('redis');

const client = redis.createClient({
  url: process.env.REDIS_URL || 'redis://YOUR_REDIS_HOST:6379'
});

client.on('error', (err) => console.error('Redis error:', err));
client.on('connect', () => console.log('Connected to Redis'));

module.exports = client;
```

The client takes its address from the `REDIS_URL` environment variable, so she sets that variable on the new server. Without it, the code falls back to a placeholder URL on port 6379, in which `YOUR_REDIS_HOST` stands in for a real host. The file logs the `error` and `connect` events, so "Connected to Redis" in the console confirms the connection. It exports the client for the middleware and `index.js` to use.